**Post-incident review: replies attached to the wrong support tickets (Claude batches, Java SDK)**

*What happened.* A helpdesk team used the Claude Message Batches API, which processes Messages API requests asynchronously, to draft replies for a queue of tickets. Its Java job paired the first result with the first ticket, the second result with the second ticket, and so on. Agents found drafts that answered someone else's question.

*Cause.* The Message Batches API returns results in any order, so a result's position says nothing about which request produced it. The reliable link is the custom ID, the string given to `.customId(...)` on `BatchCreateParams.Request.builder()` and read back from each result as `response.customId()`.

*Second defect.* The job assumed that every request succeeded. A request can also come back errored, canceled or expired, and the SDK exposes each of these through its own accessor on `response.result()`, checked with `ifPresent`.

*Fix.* Each request now carries its ticket number as the custom ID. Once the batch has ended, the job opens the result stream in a try-with-resources block and reports problems by ticket. Here `client` is the configured SDK client and `batch` is the ended `MessageBatch`.

```java
try (StreamResponse<MessageBatchIndividualResponse> results =
        client.messages().batches().resultsStreaming(batch.id())) {
    results.stream().forEach(response -> {
        String ticket = response.customId();
        response.result().errored().ifPresent(failed ->
            System.out.println(ticket + ": " + failed.error().error()));
        response.result().canceled().ifPresent(canceled ->
            System.out.println(ticket + ": canceled"));
        response.result().expired().ifPresent(expired ->
            System.out.println(ticket + ": expired - resubmit"));
    });
}
```

*Follow-up actions.* Successful drafts are stored under `ticket` as well, never under a list index. The details from `failed.error().error()` go to the job log, and tickets whose requests expired are resubmitted.